**A plugin is hidden or has the wrong level**

With `"by_plugin"` set on a marketplace in Claude Desktop on 3P (20.3155.0 or later), a plugin that vanishes unexpectedly may have a level that the app can't read, such as a misspelled one. A plugin that instead behaves like the unnamed ones covered by `"*"` may have its name mistyped under `plugins`, which leaves the intended level without effect. To locate mistyped names, open the in-app configuration window and click **Validate**.